**Glossary: terms used to describe Claude Mythos 5.2**

**Adaptive thinking.** A mode in which the Claude model decides for itself how much to think, steered by the effort parameter. On Claude Mythos 5.2 it is always on, as it is on Claude Fable 5.2, Claude Opus 5.6 and Claude Sonnet 5.6.

**Extended thinking.** The manual mode on earlier Claude models, controlled with `budget_tokens`. It is a different mechanism from adaptive thinking, and the two names should not be swapped.

**Default effort.** The value that the effort parameter takes on the Claude API when a request does not set it. Claude Mythos 5.2 and Claude Fable 5.2 default to `high`. Claude Opus 5.6, Claude Sonnet 5.6 and Claude Haiku 5.5 default to `medium`.

**Fast mode.** An option that delivers faster output from Claude Mythos 5.2 in Messages API requests, charged at premium pricing.

**Reliable knowledge cutoff.** The date up to which a model's knowledge is at its most extensive and reliable. It is June 2026 for Claude Mythos 5.2, Claude Fable 5.2 and Claude Haiku 5.5, and October 2026 for Claude Opus 5.6 and Claude Sonnet 5.6.

**Training data cutoff.** A separately listed specification. For Claude Mythos 5.2 it is also June 2026.

**Current tokenizer.** The tokenizer introduced with Claude Opus 4.7. With it, 1M tokens corresponds to roughly 555k words, or about 2.5M Unicode characters. Models that came before Claude Opus 4.7 fit about 750k words into 1M tokens, so word-to-token ratios measured on them do not carry over.